Newcomers to Anthropic's terminal-based agentic coding tool usually need to understand what the tool is, learn how it operates, and pick up the main workflows for doing real work. Claude Academy has a starter course built around those three goals. It is titled Claude Code 101, and it appears under "Start here" for Claude Code.